**Q: Half my company builds on AWS, another group is on Google Cloud, and one team lives in Microsoft's stack. Can all of them get Claude Opus 5.6 and Claude Sonnet 5.6?**

All three groups were covered from day one. When Claude Opus 5.6 (`claude-opus-5-6`) and Claude Sonnet 5.6 (`claude-sonnet-5-6`) launched on December 21, 2026, both were available in the same six places:

- the Claude API
- Amazon Bedrock (`bedrock-runtime`)
- Claude Platform on AWS
- Claude Models on Google Cloud (Anthropic managed)
- Claude Models on Google Cloud (Google managed)
- Claude in Microsoft Foundry

One caution applies to Claude Opus 5.6: it requires 30-day data retention unless your organization is eligible to use it with zero data retention, so cloud platform users should check that they meet that requirement.